**Loading a skill in three stages**

A skills-compatible agent does not hand the model everything about a skill at once. The model first sees a catalog of names and descriptions, then gets a skill's full instructions once it activates that skill, and finally loads supporting resources when those instructions point to them. All agents that support Agent Skills share this ordering of catalog, instructions and resources, and its name is progressive disclosure.